**Q: Can `--plugin-dir` take more than one plugin? One of mine is zipped.**

Yes to both. The Claude Code `--plugin-dir` flag accepts either a plugin's root directory or a `.zip` archive of that directory, and you repeat the flag once for each plugin you want. The two forms can be mixed in one command when you start `claude` from your shell:

```bash
claude --plugin-dir ./my-first-plugin --plugin-dir ./other-plugin.zip
```

This loads `my-first-plugin` from its directory and the second plugin from its archive. The root directory is the plugin's own directory, the one holding component folders such as `skills/`. Plugins loaded this way are available for that session only and aren't installed. Managed settings can turn off `--plugin-dir`.